The Claude Batch API handles requests asynchronously at half the standard price. Its input/output rates per million tokens, in USD, are:

- Claude Fable 5.2 and Mythos 5.2: $4/$20
- Claude Fable 5.1, Mythos 5.1, Fable 5 and Mythos 5: $5/$25
- Claude Opus 5.6 and 5.5: $2/$10
- Claude Opus 5, 4.8, 4.7, 4.6 and 4.5: $2.50/$12.50
- Claude Sonnet 5.6, 5.5 and 5: $1/$5
- Claude Sonnet 4.6: $1.50/$7.50
- Claude Haiku 4.5: $0.50/$2.50